**Q: Hi! I'm wiring up some webinar promotion features on Zoom. I want to generate invite links, read the tracking sources, and fetch the webinar's token. What OAuth scopes are tied to those?**

Those are three endpoints with three different granular scopes, as listed in the OAuth reference file `granular-scopes.md` of the Zoom plugin in Anthropic's knowledge-work-plugins repository. Create webinar's invite links is a write operation and uses `webinar:write:invite_links`. Get webinar tracking sources uses `webinar:read:list_tracking_sources`. Get webinar's token uses `webinar:read:token`.

Each scope is also offered with two suffixes, `:admin` and `:master`. For the token endpoint, the full set reads:

```
webinar:read:token
webinar:read:token:admin
webinar:read:token:master
```